A general counsel is writing down her team's stances on software subscription terms and has one flat list, with nothing showing which items matter most. The saas-msa-review skill in the commercial-legal plugin of Anthropic's claude-for-legal repository expects more structure. It says the `SaaS positions` section of the team's playbook, at `~/.claude/plugins/config/claude-for-legal/commercial-legal/CLAUDE.md`, should distinguish three kinds of terms: those the team will always push on, those it fights over only for material deals, and those it lets slide. Claude uses these lines to pick battles, since the skill holds that SaaS vendors, especially large ones, are reluctant to negotiate their paper. If her playbook doesn't draw the lines, the skill tells Claude to ask.